**Code review: key handling in a custom Access Transparency log verifier**

This Python fragment loads signing keys for the Access Transparency log (beta) from the parsed JSON response of the Compliance API call `GET /v1/compliance/transparency_log/keys`. The function `parse_key` is the team's own ECDSA-only helper, and `note` is the text of a checkpoint, the log's signed statement of size and root hash.

```python
keys = {k["key_hash"]: parse_key(k["verifier_key"])
        for k in response["log_keys"]}
signature_lines = note.split("\n\n", 1)[1].splitlines()
assert len(signature_lines) == 1
```

**Finding 1: parsing comes before the algorithm check.** Each `verifier_key` goes to the parser whatever its type. A verifier must look at `algorithm` first and pass over keys it cannot handle.

**Finding 2: the single-signature assertion.** Checkpoints with more than one signature line have to be accepted. Findings 1 and 2 both need fixing before February 5, 2027.

**Finding 3: the endpoint is trusted unconditionally.** Only keys in Anthropic's published fingerprints table are legitimate, regardless of what the endpoint returns. The ECDSA key `1dff5fe4`, the current signer since 2026-08-17, can be pinned by its full fingerprint:

```python
PUBLISHED = {
    "1dff5fe420d49743fe444a04fc17f818eea856699dec2ebbc24df15602c74a58",
}
keys = {}
for k in response["log_keys"]:
    if k["algorithm"] != "ecdsa_p256_sha256":
        continue
    if k["fingerprint"] not in PUBLISHED:
        continue
    keys[k["key_hash"]] = parse_key(k["verifier_key"])
signature_lines = note.split("\n\n", 1)[1].splitlines()
```

The `fingerprint` is the SHA-256 of the key's DER `SubjectPublicKeyInfo`, so it can also be recomputed from the decoded `public_key`. Retired keys keep their rows in the table, along with service dates.

**Follow-up.** Should the team add ML-DSA-65 support, the verifier should demand that signature as well as the ECDSA one, while still accepting checkpoints that lack it before February 12, 2027.